Length alone doesn't get a Claude Tag Bundle's plugin list rejected. Returning a list of 215 plugin IDs unchanged, or cutting it to 205, stays clear of the limit in the Claude Tag API, a beta open only to Claude Enterprise organizations. Include one new plugin while the request holds over 200 distinct IDs, and the response is `400` with the code `plugin_limit_exceeded`.